So that cleanup on a cluster touches only what a session made, every object the session creates carries a label, and objects are created solely in the namespace the user has named. Output files stay with the user too: they go to the working folder or work volume, and none are written back to Anthropic's `anthropics/life-sciences` repository. This is how the Binder Gauntlet guide describes Claude's handling of files and cluster objects during a de novo miniprotein binder design run.